**Claude Code assumes a 200K window for model IDs it can't identify, right?**

*That's what I learned when I first set up our deployment, and I've been planning around it.*

That held before Claude Code v2.1.323. From v2.1.323 on, a pinned model ID that Claude Code can't match to a model gets a 1M token context window by default.

What you need to do depends on your version. On v2.1.323 or later, check what the model behind the ID accepts, and if it is less than 1M, set the real window yourself. On versions before v2.1.323, where Claude Code assumed 200K for an unmatched ID, append the `[1m]` suffix to the ID to get 1M, provided the model accepts that much.